One error banner, "Assistant unavailable, try again later," covers every case in a bike-shop repair estimator. The developer suspects it misleads shops that Anthropic has acted against.

Each shop has a Claude Platform user profile, and the `type` of each entry in its `enforcement_actions` list tells two situations apart. A `restriction` limits how Anthropic serves that end customer until the restriction ends, and some of the shop's requests might still succeed in the meantime. A `ban` is heavier: Anthropic has stopped serving the shop where the ban applies and doesn't plan to serve it there again. A ban carries no end date, and the shop can't clear it.

So the estimator needs two messages. The restriction text can say that some estimates may still work. The ban text shouldn't suggest waiting or offer the shop steps to undo it.